**Handling a request whose headers disagree with its body**

Suppose a Model Context Protocol (MCP) POST over Streamable HTTP carries `Mcp-Method: tools/call` while its JSON-RPC body says `"method": "prompts/get"`. Whichever component processes that body has to reject the request, whether it is the MCP server or a network intermediary along the path. The same holds when `Mcp-Name` differs from `params.name` or `params.uri`. This MUST-level requirement is the server behavior rule of SEP-2243, created on 2026-02-04.